Rows in a freight forwarder's web table of plugin access rules all receive an empty key, because the front end reads an `id` from each record. The "changed by" column is blank too.

A `plugin_installation_setting` object in the Plugins API (Claude Enterprise) has neither piece of data:

```json
{
  "type": "plugin_installation_setting",
  "plugin_id": "plugin_01Hq3vX8kZcN2mB7pR4tY9wL",
  "target": { "type": "rbac_group", "rbac_group_id": "rbac_group_01F3xQqQzXyWvUtSrQpOnMlK" },
  "installation_preference": "available",
  "created_at": "2026-09-02T10:00:00Z",
  "updated_at": "2026-09-02T10:00:00Z"
}
```

A setting is addressed by `(plugin_id, target)`, so that pair makes the row key. No actor is recorded on the object; the "changed by" value comes from the `plugin_installation_preference_updated` event on the Activity Feed. The table also cannot use the plugin's own `updated_at` to notice edits, because changing a setting does not alter that timestamp.